A technology journalist is writing about whether founders who build on AI have been surprised by how quickly the models improve. She wants a view from someone running a company in a demanding field, and cybersecurity fits.

Galina Antova, co-founder and CEO of the cybersecurity startup Kai, gave such a view in Anthropic's customer case study on the company. "Frontier model advances are accelerating what is possible faster than we anticipated when we started building," she said. The pace bears directly on Kai, which uses Claude as the analysis layer of its autonomous defense platform and whose architecture is designed so that its capabilities advance as frontier models advance. The journalist should attribute the remark to Antova as her own assessment, measured against what Kai expected when it began building.